**`claude-runner-default-deny`**

`claude-runner-default-deny` is a Kubernetes NetworkPolicy that blocks traffic for Claude Code self-hosted runner pods lacking the `egress: agent-proxy` label, in setups with the self-hosted Agent Proxy (public beta). First move the orchestrator, a proxy pod, and other workloads out of the runners' namespace, because the policy cuts them off from DNS, the Kubernetes API, and the Anthropic API. Outside Kubernetes, skip it.

```yaml
apiVersion: networking.k8s.io/v1
kind: NetworkPolicy
metadata:
  name: claude-runner-default-deny
  namespace: claude-runners
spec:
  podSelector: {}
  policyTypes: [Ingress, Egress]
```